Players of a text adventure game watch long scene descriptions arrive from the Claude API, and the studio's developer is ready to pay extra for quicker text. The lever he has in mind is fast mode, which costs money, so its cost belongs next to its gain in any decision.

It is also not the only way to move that part of the wait. A task's time is approximately calls × time to first token + output tokens ÷ output speed + everything else. Producing fewer output tokens, with thinking counted among them, moves the same term as fast mode and adds no cost.

Adding no cost refers to dollars only: shorter scenes can still change quality, so the game's eval has to confirm that they hold up. Asking `/claude-api latency-optimize is fast mode worth it for us?` returns an answer for his code, changes nothing, and offers a priced measurement.